**Forum reply: "My Claude routing prompt keeps growing. What now?"**

> I classify helpdesk tickets with the Claude API. Every time something is misrouted I paste in another sample ticket, and the prompt is getting hard to manage. I've already done the usual prompt engineering.

Adding samples was a sound instinct, since examples are the most effective way to improve classification performance. For complex scenarios there are strategies to consider beyond standard prompt engineering techniques and guardrail implementation strategies: a taxonomic hierarchy, example retrieval from a vector database, and explicit handling of expected edge cases. The first two deal with prompt size, so work out why yours is growing.

Count your intent categories first. More classes demand more examples, and with 20+ categories you can consider a hierarchical system built from a mixture of classifiers. It takes two steps: organize the intents into a taxonomic tree, then create classifiers at every level of that tree so routing cascades from broad groups to specific intents.

If the category list is short but customers describe their problems in very different ways, the cause is variability, and it can be hard to fit enough examples into a single prompt. Move the samples into a dataset behind a vector database. When a ticket arrives, a similarity search finds the examples closest to it, and you give those to Claude. Anthropic's classification recipe walks through this approach, which has been shown to take accuracy from 71 percent up to 93 percent: https://platform.claude.com/cookbook/capabilities-classification-guide

When the misrouted tickets share a recognizable pattern, such as indirectly worded requests, the third strategy applies, and you write instructions or examples for that pattern.